**Q: I summed the per-team rows of our Claude cost report and got more than the whole organization spent. Bug?**

It's by design. Grouping the beta Get Cost By Dimension report (`GET /v1/organizations/analytics/cost`) by `rbac_group_id` counts any membership: a user who belongs to several RBAC groups (teams) contributes their full usage to each group's row. Named rows overlap, and their sum can exceed the org total. For the true total, run the same query without `group_by[]`.

Each ID uses the tagged `rbac_group_...` spelling that the activity resources use, so a team keeps one ID across resources, and the value works as an `rbac_group_ids[]` filter. A null `rbac_group_id` in grouped results is the single unassigned row, covering users who were in no group on that UTC day.